Two questions go to the end customer (the platform's own customer) first when their zero data retention (ZDR) application to Anthropic hasn't shown up as approved on the Claude API. Is it in review, declined, or still approved? Was the user profile linked to the approved organization? Next the platform examines its own side: all prerequisites, acceptance of the Platform Zero Data Retention terms, and an `access_type` of `application`. An approved customer who still isn't `active` is escalated to the account team, so that Anthropic can check the profile. This sequence is needed because the response states no reason for an inactive `data_retention_exemption.status`.